**Q: I maintain a Claude Code self-hosted runner that uses `--trust-workspace false`, and we start it through a wrapper script. What should I prepare before moving to 2.1.339?**

Claude Code 2.1.339 made a breaking change to `--trust-workspace false` on the self-hosted runner. Before you update, put the following items that sessions need in the host's `settings.json`: the allow rules, the folders (written as full paths), the sandbox hosts and the model.

Check the wrapper script too, because the release changed which variables it must pass on. If the script passes a fixed list of variables, that list now needs these three:

```
SESSION_INGRESS_URL
CLAUDE_RUNNER_API_BASE_URL
CLAUDE_CODE_RUNNER_FORWARDER_ORIGIN
```